Async tools change when Claude can resume work after calling a slow custom tool on the Claude Messages API. Under ordinary tool results, Claude gets none of a turn's results until the slowest call has returned. With the feature, the application answers the slow call at once, using a `tool_result` block with `status: "running"`, and Claude keeps working. The real outcome follows in a later `tool_result` block for that call, whenever it is ready.